OpusClip's planned pre-call research agent listens for new calendar events and drops a brief into the meeting 12 hours before it happens. It was one of three proactive agents that the B2B revenue team at OpusClip, an AI video clipping platform, was actively building toward, according to Anthropic's Claude Code case study of the company. The agent belongs to OpusClip's planned move away from workflows that wait for a slash command or a scheduled report.